`message_start` and `message_stop` are the two events that mark the ends of a Claude API stream. `message_start` fires a single time, at the beginning, and contains the message metadata. `message_stop` also fires a single time, at the end, and signals that the message is complete. This differs from `content_block_delta`, which repeats for each token or chunk of content.